`BetaManagedAgentsCredentialValidation` is the object that the Claude API's beta `mcp_oauth_validate` endpoint returns after probing a vault's MCP OAuth credential against its MCP server. Its `type` is `"vault_credential_validation"`. The remaining fields are `credential_id`, `vault_id`, `has_refresh_token` (a boolean saying whether a refresh token is configured), `mcp_probe`, `refresh`, `status` and `validated_at`, the date-time when the probe was performed. A 200 response looks like this:

```json
{
  "credential_id": "vcrd_011CZkZEMt8gZan2iYPQfSkw",
  "has_refresh_token": true,
  "mcp_probe": null,
  "refresh": null,
  "status": "valid",
  "type": "vault_credential_validation",
  "validated_at": "2026-03-15T10:00:00Z",
  "vault_id": "vlt_011CZkZDLs7fYzm1hXNPeRjv"
}
```